**Q: What does the draft skill in Anthropic's legal-clinic plugin actually produce?**

The draft skill, part of the legal-clinic plugin in Anthropic's claude-for-legal GitHub repository, produces a first draft of a common law school clinic document: a motion, letter, petition, declaration or similar. It works from practice-area templates, such as asylum applications, eviction answers, protective order petitions and demand letters, and it formats the document for the clinic's jurisdiction.

What comes out is explicitly a starting point and not final work product. The student has to analyze the draft and revise it, and the supervising professor reviews it before anything goes anywhere.